**Safe to search-and-replace `workspace_id` and `group_type` across the repo?**

*A teammate says Anthropic removed both from the Admin API in version `2026-10-21`, so I was going to swap every occurrence for the new names in one commit.*

A blanket replace would break your requests. The removals in API version `2026-10-21` affect response fields only. In responses, an API key's `workspace_id` gives way to `scope`, and a rate limit's `group_type` gives way to `group.type`. On the request side, two inputs keep their names: the `group_type` query parameter and the `workspace_id` filter on the API key list.

Go through the matches one at a time. Leave the code that builds filters alone, and change the code that reads results. The reading code deserves the closer review, since the old response fields disappear with no error.